A moderator of a virtual town meeting wants a button that picks which resident's camera goes to the broadcast, and she wants to change her pick as the evening goes on. The contractor who is building the button needs the sequence of steps.

Zoom RTMS handles this with single individual participant video, added in March 2026. The media-types reference in the Zoom plugin for Claude gives the configuration rules:

1. Set the video `data_opt` to `VIDEO_SINGLE_INDIVIDUAL_STREAM`.
2. Subscribe to `PARTICIPANT_VIDEO_ON` / `PARTICIPANT_VIDEO_OFF`.
3. Send `VIDEO_SUBSCRIPTION_REQ` with the chosen participant's `user_id`.

When the moderator picks a different resident, the app sends another `VIDEO_SUBSCRIPTION_REQ` with the new `user_id`. A new subscription overrides the previous participant stream, so the second camera replaces the first. The two feeds do not arrive together, because RTMS currently supports only one individual participant video stream at a time.